**Questions and answers about MCP example servers**

Model Context Protocol (MCP) servers connect Large Language Models (LLMs) to tools and data sources. These questions concern the official reference servers and where to look beyond them.

*Is there an official server intended for testing?*
Yes. Everything is the reference and test server. Prompts, resources and tools are all present in it, and its code is in `src/everything` of the `modelcontextprotocol/servers` GitHub repository.

*Does the name "Everything" mean that it bundles the other reference servers?*
It is described only as a reference and test server with prompts, resources and tools. Capabilities such as web fetching are listed under their own servers.

*Which server brings a web page to the model?*
Fetch does. It performs two jobs: fetching web content, and converting that content so that an LLM can use it efficiently. Its directory is `src/fetch`.

*What is Sequential Thinking for?*
It is the reference server for problem-solving through thought sequences, in a way that is dynamic and reflective. Its directory name runs the two words together as `src/sequentialthinking`.

*I need a server for a task that no reference server covers. Where should I look?*
Try the MCP Registry at registry.modelcontextprotocol.io. Companies and members of the community publish servers that are listed there.

*How do reference servers and Registry servers differ?*
The reference servers are the official examples, meant to demonstrate core MCP features and SDK usage. The Registry is where to find servers from companies and community authors.